Fixing a bug in a script inside the sandbox calls for two abilities: Claude has to view and change the file, then run a command to test it. On the Claude API, both arrive automatically when the code execution tool is declared. Shell commands go through `bash_code_execution`, while creating, viewing and editing files goes through `text_editor_code_execution`. The declaration to include in `tools` is:

```json
{
  "type": "code_execution_20260120",
  "name": "code_execution"
}
```